# Worked example: starting a long task with the 1M context window

An analyst at an agency uses Claude Desktop on Claude for Government and expects to spend many exchanges revising a long report. She wants Claude to keep as much of the conversation in view as possible, which is what the context window measures. The unit is the token, a short piece of text that is roughly a word or part of one.

She opens the model picker, which shows the Claude model that answers her and lets her switch to another. One of her models offers a window of about one million tokens (1M). New conversations and tasks on such a model use that window.

Her picker lists this model twice, because her copy of Claude Desktop is older than version 2.31226.0. To be sure of the larger window, she checks that the entry marked **1M context window** is selected as she starts the new conversation. Had she been starting in Code, she would have looked for the entry marked **1M**.

Well into the work, a note appears that begins **This conversation is long** and gives the conversation's size in tokens. She reads the figure and sends her next message, since the app lets her keep going.

Later still, Claude compacts the conversation. Compacting is the app's name for Claude summarizing the earlier part to make room and then carrying on from the summary. Because she is on a 1M window, this step comes later than it would have with a window of about 200,000 tokens (200K).